**Q: There's no dollar figure anywhere in the rows I get from Claude's analytics usage call. Am I missing a parameter?**

No parameter is missing; the money is on a different endpoint. The Usage and Cost Analytics API, which is in beta, splits the two kinds of data:

| Endpoint | Reports |
| --- | --- |
| `GET /v1/organizations/analytics/usage` | Token counts and request counts |
| `GET /v1/organizations/analytics/cost` | Cost in USD |

Call the cost endpoint for dollar amounts and keep the usage endpoint for tokens and requests. Each one reports historical data for your organization, broken down by the dimensions you choose, such as model, workspace, API key, or the user or service account behind each request.